**Claude for Outlook's setup screen says "Your admin needs to approve access". Approve what, and what am I supposed to do?**

The approval is a one-time permission to read your mailbox. Claude for Outlook needs it for features that look beyond the email you have open, such as triage, search, and free/busy lookups. On the administrator's side, the step is granting Microsoft Graph consent.

Your part is short. Select "Copy link for your admin" and send the link to your Microsoft 365 administrator. After they approve, return to the setup screen and select "I've been approved".

You can work in the meantime by selecting "Continue without mailbox access", which lets you use Claude on the open email. The other features stay off until the administrator acts.